Working in his terminal, Yusuf asks Claude for a large review that is split across many agents and runs in the background. The site reliability engineer would like to see how it is going, and if the plan turns out well he wants to keep it.

The Claude Code CLI covers both wishes. His review is a dynamic workflow, meaning a JavaScript script that Claude writes to spawn and coordinate subagents. This command lets him watch workflow runs interactively:

```
/workflows
```

In the CLI he can also save a workflow with a keystroke. A workflow script is a file, and one saved in a project's `.claude/workflows/` directory can be re-run by name. Developers who launch workflows from the Python Agent SDK follow progress differently, by streaming events through `query()`.